A price-comparison agent fetches whole shop pages through a tool. To control size, it sends each page in full once, then cuts older pages to their first paragraph on later requests to Claude Opus 5.5.

That second step breaks preserved thinking on the Claude API, which checks that everything before a replayed `thinking` block is unchanged. Trimming or clearing a `tool_result` on the client after it was sent is reported as `tool_results_rewritten` (kind `blocks_modified`).

The cut belongs before the first send:

```python
MAX_CHARS = 8000                      # the app's own limit
page_text = fetch_page(url)[:MAX_CHARS]
# page_text goes into the tool_result once and is never edited
```

For clearing old results later, there is server-side context editing (`clear_tool_uses_20250919`, beta `context-management-2025-06-27`). A client-side prune belongs only at a declared boundary, written as a pure function of the growing history.